# Checklist: unattended Claude Code work and the data it leaves behind

Use this list when Claude Code runs in scripts, in the background or in the cloud.

- [ ] **Read every turn's answer.** Background work can start another turn in a `-p` run. Claude Code 2.1.353 (December 18, 2026) added `earlier_results` to the JSON output for this case; it contains the answers of earlier turns.

  ```bash
  claude -p --output-format json
  ```

- [ ] **Keep a goal within 8,000 characters.** Version 2.1.354 (December 21, 2026) doubled the `/goal` limit from 4,000. It also had Claude stop sooner once the goal is met, and report when nothing but a limit such as "or stop after 20 turns" ended it.

- [ ] **Know which requests carry `inference_geo`.** If you set one in `CLAUDE_CODE_EXTRA_BODY`, status summaries and `--bg` names have sent it since 2.1.354. When the small model (`ANTHROPIC_DEFAULT_HAIKU_MODEL`) is Haiku 4.5, they use the session's model.

- [ ] **Give setup commands the secrets they need.** For Claude Code on the web, 2.1.353 added `with-network-secrets` for cloud environment setup scripts. Put it before a command, and that command can use the environment's network secrets, for example to reach your company's own registry.

- [ ] **Review costs per pull request.** In Code Review admin settings, 2.1.353 added a "Pull request" choice to the cost CSV. It lists each pull request reviewed in your chosen dates on its own row, with review count and cost.